Working with the ONLYOFFICE Document Editor's own API contract (v8.2.0+) involves tasks such as embedding the editor through `DocsAPI.DocEditor`, putting together the config/document/editorConfig/events payload, and implementing the `callbackUrl`. Guidance on these tasks comes from an agent skill in the Claude marketplace plugin ONLYOFFICE Developer Tools, and the skill's name is `doceditor`.